`inactive` is a value that a feature, such as `storage`, can keep when a platform offers Enterprise Frontier Safeguards (EFS) to its customers on Claude Platform. Features here are the ones that a customer's approval covers. One cause is a mark, the platform's record that a customer is eligible, made while the platform had only the zero data retention (ZDR) terms. Such a mark leaves `storage` at `inactive`, and the customer's EFS status can stay `pending`. The Anthropic account team handles any other cause. A platform without an account team contacts the Anthropic sales team.